A school administrator has installed Claude's add-in and uses new Outlook on Windows at his desk and Outlook on the web at home. Each time he wants Claude, he clicks through menus trying to remember where it was.

In both of these clients, Claude for Outlook opens the same way. He opens or selects a message, selects Apps on the message's action bar or More apps on the ribbon, and then selects Claude.

To stop searching for it, he can pin the button: select More apps on the ribbon, right-click Claude, and select Pin. Claude then stays on the ribbon and the action bar. That Pin command only keeps the button visible. Keeping the Claude pane open while moving between emails is a different control, the pin icon at the top of the pane.